`Unable to connect to Anthropic services` is the error Claude Code prints when its first-run connectivity check fails. Before it shows the sign-in step during first-run setup, Claude Code tests whether it can reach two hosts, `api.anthropic.com` and `platform.claude.com`. A failure on either one makes it print the reason and exit, for example:

```text
Unable to connect to Anthropic services
Failed to connect to api.anthropic.com: ECONNREFUSED
```